A climbing gym's membership assistant kept answering after a botched credential change, so its developer plans to reboot the host tonight and look at the problem tomorrow.

That reboot is the risky part. The host runs an MCP tunnel for Claude Enterprise on Docker Compose, and the developer was replacing its connect token, which a tunnel client reads at startup. When the second tunnel client fails during this switch, the old client keeps serving, which is why nobody noticed. However, the switch has already overwritten `data/connect-token` with the new token. If the old client restarts, it reads that stored token and no longer the one it started with.

The developer should recover in the same shell as the switch: remove the second client and correct the cause. If the correction has to wait, the old token goes back into `data/connect-token`.